Reviewing a pull request for a community-theater ticket scanner, a senior developer spots a deployment file that puts the team's main Claude credential on the machine where an agent executes shell commands.

She rejects it, because a Claude Managed Agents self-hosted sandbox (beta) on the Claude API uses two credentials in two places. The worker host, where the environment worker runs tool calls, gets the environment key, which authenticates the worker to its queue:

```bash
export ANTHROPIC_ENVIRONMENT_KEY="sk-ant-oat01-..."
export ANTHROPIC_ENVIRONMENT_ID="env_..."
```

The Claude API key, set as `ANTHROPIC_API_KEY`, belongs on the developer's own machine, where it creates sessions and reads queue stats. It must stay off the worker host, since the agent's tool calls could read it there. The fix is to remove it from the deployment file and supply the environment key, generated in the Claude Console.